**Worked example: an on-brand deck and wireframe in Claude Desktop on third-party (3P)**

Consider a hypothetical company that runs Claude Desktop on third-party (3P) and has Design and Slides enabled for its users. These features, which let people make designs and slide decks with Claude, reached general availability on 3P according to Anthropic's Claude changelog.

The company wants its decks and designs to look like its brand. For this, Claude accepts a design system: a folder containing the brand's colors, type, logos, and rules. An admin at the company shares the design system with the organization, and the mechanism for that sharing is a plugin.

One employee asks Claude for a slide deck. Because Claude has been given the design system, the deck follows the company's brand. The employee wants to change a heading on one slide and makes the edit directly in the artifact that Claude returned.

A second employee asks Claude for a design, in this case a wireframe, and can likewise edit what comes back within the artifact. This employee wants the wireframe to follow a different brand, whose colors, type, logos, and rules are kept in a separate folder. Users are able to add their own design systems, so the employee adds that one in Settings > Design systems.

The example shows both ways a design system reaches Claude on 3P:

| Who | How |
|---|---|
| Admin | Shares a design system with the organization as a plugin |
| User | Adds their own in Settings > Design systems |